The Claude Code session template recommended in Anthropic's Founder's Playbook contains the architectural context document (the project's CLAUDE.md file), the specific task for that session, and any constraints or patterns to observe. A session begins with the founder revisiting the scope document, which defines what the minimum viable product does and does not do, and providing CLAUDE.md to the model. It ends with a brief log entry in the context document covering what was built, what was decided and what assumptions were introduced. The guide calls those five minutes cheap insurance against compounding architectural drift.